Workflow lock-in, according to Anthropic's Founder's Playbook, deepens the longer users run a product inside their daily operations. Over time they build automations on top of it, train people to use it, and connect it to their data sources and other tools. The prompts they develop, the workflows they refine and the outputs they standardize all take shape around what the product does and how it does it. At that point, the guide says, switching goes from a product decision to a full-scale operational project.